An after-school tutor picks up a colleague's quiz and wants to know how large the numbers get and which fraction sizes appear before helping a child with it. In the teacher guide of Anthropic's `k12-check-for-understanding` skill (repository `anthropics/k12-teacher-skills`), the Focus callout, marked up as `<div class="lc-focus">`, answers that.

It runs three or four short sentences, each with one thought and with students as the subject. It says what students do, in a teacher's words. It gives the constraints the confirmed focus carries (number range, denominator set, operation, representational form) in a sentence of their own, so the tutor can find them quickly. It also explains why this focus now.

The skill tells Claude to state the focus as "A fact about the mathematics, not how it was settled," so the callout carries no account of the conversation behind it.